An auction-house agent builds its tool list fresh for each call by asking which integrations are currently up. One tool's description also embeds today's date. Nobody thought of either habit as changing the conversation.

Claude Sonnet 5.5 treats both as edits. Under preserved thinking, the Claude API records the set of `tools` in each `thinking` block's `signature`, and a later mismatch drops reasoning or fails the request. Two questions belong in the code review. First, does `tools` come from live state, such as connected MCP servers, plugins, permissions or a feature flag, so that request 2 can differ from request 1? Second, is anything dynamic rendered into descriptions or schemas? The pair diff of consecutive requests (`prefix_diff.py`) reports the second kind like this:

```text
tools: lookup_order description changed at char 23: "...order by id." -> "...order by id. Today is 2026-09-02."
```